# How to read the GitHub checks and label a runner in Claude Code 2.1.248

Claude Code 2.1.248 (August 27, 2026) added two early checks on GitHub access and a way to name a self-hosted runner. These steps walk through them.

**1. Run `/web-setup` and read any scope warning.** The release added a warning for the case where the GitHub CLI token lacked the `workflow` scope. The warning matters most for very large repositories, because pushes to them can be rejected without that scope.

**2. Launch a review with `/ultrareview <PR#>`.** For pull request 412, type:

```
/ultrareview 412
```

As of 2.1.248, the command checked before launch that the GitHub account connected to your Claude account could access the repository. When it could not, the command explained how to fix the problem. Earlier versions failed only after the cloud session had started. The account checked here is the one connected to your Claude account, while the warning in step 1 concerns the GitHub CLI token.

**3. Give a self-hosted runner a recognizable label.** A runner registers with a label, which defaults to the hostname. The same release added a flag to override it:

```bash
claude self-hosted-runner --client-label review-box
```

The environment variable is the alternative to the flag:

```bash
SELF_HOSTED_RUNNER_CLIENT_LABEL=review-box claude self-hosted-runner
```

Set neither, and the runner registers under the hostname.